**Filtering on `block.type` for both the tool call and the answer**

`block.type` identifies the kind of each item in the `content` array of a Claude API response, and Python code can filter on it twice in a tool exchange. Matching `"tool_use"` on the first response finds the call. This avoids a pitfall: text blocks might precede the `tool_use` block, so position cannot be assumed. Matching `"text"` on the follow-up response, received after the tool result was sent, yields the final answer.

```python
tool_use = next(block for block in response.content if block.type == "tool_use")
final_text = next(block for block in followup.content if block.type == "text")
print(final_text.text)
```